**A full request that turns on compaction for `claude-opus-5-6` in C#**

For a conversation already stored in a `messages` list, compaction (a beta context-management feature of the Claude API) is requested with one import, one parameter object and one awaited call. The import brings in the beta types of the Anthropic C# SDK. The object lists the beta flag and a `BetaContextManagementConfig` containing a `BetaCompact20260112Edit`. The call that accepts it is `client.Beta.Messages.Create`.

```csharp
using Anthropic.Models.Beta.Messages;

var betaParams = new MessageCreateParams
{
    Model = "claude-opus-5-6",
    MaxTokens = 16000,
    Betas = ["compact-2026-01-12"],
    ContextManagement = new BetaContextManagementConfig { Edits = [new BetaCompact20260112Edit()] },
    Messages = messages,
};
BetaMessage resp = await client.Beta.Messages.Create(betaParams);
```